**Q: Before rerunning setup on our Claude Enterprise MCP tunnel, I was going to wipe the old state so we start clean. Good idea?**

No, leave that state in place. On Helm and Argo CD, keep the `mcp-tunnel` Secret. On Docker Compose, keep the `data/` directory. Either one can hold a certificate authority (CA) that is already on the tunnel, and setup keeps such a CA.

Take care not to confuse the two Helm Secrets. `tunnel-setup` holds the setup token and is deleted as part of the new-token repair, while `mcp-tunnel` stays. An install with a different install name uses that name in place of `mcp-tunnel`. On a research preview tunnel in claude.ai, this guidance applies from release 3.0.0.